The Affinity plugin for Claude has a group of tools about companies, people and the user. Companies are covered by `get_company_info` and `get_company_list_entries`, and people by `get_person_info` and `get_person_list_entries`. The plugin's marketplace listing also names `get_current_user` and `get_relationship_strengths` among its 24 tools.